**Q: How do I get at creatives I've already saved in QuickDesign without opening the web app?**

The Designs commands in @quickdesign/cli handle this. They list, fetch, download or archive your saved creatives, and they do so directly from PostgREST. The README's quickstart exports the `QUICKDESIGN_SUPABASE_ANON_KEY` environment variable first and then runs them:

```bash
export QUICKDESIGN_SUPABASE_ANON_KEY="<your supabase anon key>"
quickdesign design list --limit 10
quickdesign design download <id> -o ./out.jpg
```

The `list` call is capped at 10 designs by `--limit 10`, and `download` saves the design with the given ID to the path after `-o`. According to the README's environment variable table, a production default for the key ships in the binary, and the variable overrides it.